Omar supports a university's course registration app. Some copies of it freeze and stay frozen, while others receive student traffic before they are able to answer. He wants the cluster to deal with both automatically.

The example Kubernetes Operations skill in Anthropic's plugin-dev advanced plugin example (enterprise-devops sample, anthropics/claude-plugins-official) calls health checks essential for reliability and describes two kinds. A `livenessProbe` restarts unhealthy pods, which handles the frozen copies. A `readinessProbe` removes unready pods from the service, which keeps traffic away from the others. Its sample uses `httpGet` on port 8080 for both:

```yaml
livenessProbe:
  httpGet:
    path: /health
    port: 8080
  initialDelaySeconds: 30
  periodSeconds: 10

readinessProbe:
  httpGet:
    path: /ready
    port: 8080
  initialDelaySeconds: 5
  periodSeconds: 5
```

Liveness checks `/health` after 30 seconds and then every 10. Readiness checks `/ready` after 5 seconds and then every 5.